A platform team at an online travel agency scripts nearly all of its infrastructure. Its itinerary planner runs on Claude Platform, and the team wants stored data encrypted with a key from its own cloud. An engineer has drafted a manual checklist for connecting that key and would rather make it a scripted step.

The Admin API handles this. With customer-managed encryption keys (CMEK), an organization creates a key in its own AWS KMS, Google Cloud KMS, or Azure Key Vault, and Anthropic uses it to encrypt certain data at rest. On Claude Platform, that key can be both added and attached through the Admin API. The script deserves careful review before it runs, since an attached key can't be removed or replaced. CMEK also has to be turned on first, which an eligible organization arranges through its Anthropic account team.